**The business-pulse skill: purpose and scope**

business-pulse is one of the skills in Anthropic's small-business plugin, published in the GitHub repository anthropics/knowledge-work-plugins. A skill here is a set of written instructions that Claude follows for a particular kind of request. This one produces a one-page, cross-functional snapshot for owners of small and medium businesses: it draws live data from every connected tool, condenses it into one scannable brief, and names the single most important thing to act on today.

Five areas make up the page, each fed by its own kind of tool. Cash position comes from the ledger, which may be MYOB, NetSuite, QuickBooks, Xero or Zoho Books. The sales trend comes from PayPal, Square or Stripe, and pipeline movement comes from HubSpot. The calendar supplies this week's commitments, while Gmail or Microsoft 365 and Slack supply urgent watch-list items.

Ordinary questions start the skill. An owner might ask how the business is doing, request a snapshot, a daily brief or a Friday recap, or say something like "what am I missing" or "catch me up on the business." A start-of-week briefing takes a different route: it goes to /monday-brief, which runs business-pulse as its first link.

The depth of the result depends on connectors, the integrations that link Claude to a business's tools. The skill instructs Claude to try every available connector and to scope the report to whatever is connected, so a single connector yields a partial pulse and the full stack yields the full picture. Claude is also told to do the work itself instead of asking the user to help find the data.